**Agent loop: run by the platform, driven by the message**

Claude Managed Agents (beta) runs the agent loop on the application's behalf. During the loop, the Claude model configured on the agent determines which tools to use, based on the user's message. For example, a `claude-opus-5-6` agent with the `agent_toolset_20260401` toolset can be asked to write a Python script that saves the first 20 Fibonacci numbers to `fibonacci.txt`. A typical run shows it using `write` once and `bash` twice, although the message describes only the task and names no tool.